**New to multilingual prompting with Claude. If I only do one thing right, what should it be?**

Give clear language context, which is the first of the best practices for multilingual content. Claude can detect the target language automatically, but results are more reliable when the prompt says which language the input is in and which language you want back. A prompt for Claude Sonnet 5.6 might read: "The notes below are in Indonesian. Write the meeting summary in Japanese."

Fluency has its own lever. To enhance it, ask Claude to use "idiomatic speech as if it were a native speaker." Both steps are ordinary prompt wording: stating the input and output languages improves reliability, and the native-speaker phrase improves how fluent the output reads.